When a Windows device still won't start a WSL session in Claude Desktop after the enabling registry policy has been deployed, the app's log records why. The explanation appears in parentheses, such as `(cli-file-present)`, after the text `[wslPolicyGate] denying WSL session` in `main.log`. To get that file, use Claude Desktop on the affected device and have it copy its log folder into Downloads by choosing **Help > Troubleshooting > Show Logs in File Explorer**.